Checking every governed request across all of a Claude Enterprise organization's Claude products, without putting any software on users' devices, is possible because the check happens server-side. Anthropic's servers pass each such request to the organization's AI security server once the client has sent it and ahead of the model run. This mechanism is Inference hooks. Its beta file checks share the same server-side location but reach less far: they apply to only some of the uploads made on claude.ai.